**Matching an MCP notification to the request it concerns**

When an MCP (Model Context Protocol) server sends a notification about one specific request, the client has to work out which request is meant. The answer given by SEP-2575, "Make MCP Stateless" (created 2025-06-18), is correlation by JSON-RPC request ID. Subscription notifications point back to their `subscriptions/listen` request this way, and the approach is not limited to subscriptions. Progress updates are the named example: `notifications/progress` uses the ID of the request that originated the work. Protocol changes made after the proposal was finalized are found in the current specification, not in the SEP.